Luis, a sales engineer, finally wrote meeting-prep instructions that give him exactly the briefing he wants. He keeps them in a notes file and pastes them into the browser extension each time.

Claude in Chrome, which lets Claude work on web pages for him, can keep a successful prompt as a skill, a saved workflow that he can trigger again. He asks Claude to save it and gives it a name:

```
Can you save this as a skill? Call it "prep-tomorrow" and have it review my calendar, flag external meetings, and check for missing rooms or links.
```

From then on, Luis types "/" and selects the skill to run the workflow. Anyone who still has the classic side panel saves a shortcut instead, by clicking the shortcut icon below the successful prompt.